**Design note for administrators: how managed settings surface in Claude Code**

Managed settings are the settings that an organization applies to its users' Claude Code sessions. This note lists what users see when those settings are malformed or restrictive, whether they work in the CLI, the Desktop app or a cloud session.

*Document validity.* The managed settings document has to parse as a JSON object. If it doesn't, the whole document is without effect, and users see `Managed settings document could not be parsed as a JSON object; none of its settings are in effect. Fix or remove it.`

*Entry validity.* Individual entries can be invalid as well. The warning `Managed settings contain invalid entries, including PreToolUse/PermissionRequest hooks that are NOT loaded; fix or remove each entry:` means that the affected hooks are not loaded. Every listed entry needs a repair or a removal.

*Model limits.* Startup can fail because of model policy. One message begins `Claude Code can't start: your organization's managed settings block the default model`, and another begins `Claude Code can't start: your organization allows only the models listed in "availableModels"`.

*Provider limits.* Restricting API providers produces `Your organization's managed settings allow Claude Code to use: <providers>`, or a variant saying that no API provider at all is allowed. With `allowedProviders`, a user can end up locked out: `Your organization's managed settings (allowedProviders) leave no sign-in you can use here`.

*Connectors.* A claude.ai connector is allowed by its address, entered as `serverUrl`. The hint `To allow a claude.ai connector, enter its address as serverUrl` concerns how `serverName` entries match.